**Keeping Claude Code working until a condition is met**

Some tasks have a clear finish line but take many turns to reach. Claude Code gained a way to state that finish line on May 11, 2026, in version 2.1.139: you set a completion condition, and Claude carried on from turn to turn until it was satisfied. Tokens, turns and elapsed time updated live in an overlay panel. The feature was the `/goal` command, supported in Remote Control, with `-p`, and in interactive sessions.